**Q: Fastest way to check Claude Code telemetry is on, no infra?**

Print the metrics to your terminal. Kashyap Coimbatore Murali's Claude Code ROI guide (anthropics/claude-code-monitoring-guide) does this quick verification before any Prometheus work:

```bash
export CLAUDE_CODE_ENABLE_TELEMETRY=1
export OTEL_METRICS_EXPORTER=console
export OTEL_METRIC_EXPORT_INTERVAL=1000
claude -p "hello world"
```

`CLAUDE_CODE_ENABLE_TELEMETRY=1` switches telemetry on, `OTEL_METRICS_EXPORTER=console` picks the console as the OpenTelemetry metrics exporter, and `OTEL_METRIC_EXPORT_INTERVAL` sets the export interval to 1000. Running the one-line prompt should then print metrics to the console. In the guide's sample, the output shows a resource attributes block with `service.name` set to `claude-code`, followed by a `claude_code.cost.usage` data point. Seeing output like that confirms telemetry works.